Project, workspace ID, location, and base URL each have an environment variable, such as `ANTHROPIC_GOOGLE_CLOUD_PROJECT`, in the SDK client for Claude Models on Google Cloud (Anthropic managed). The credential is different: the client has no variable of its own for it. To authenticate with a service account key file through the environment, rely on Application Default Credentials and put the file's path in `GOOGLE_APPLICATION_CREDENTIALS`.